**`clear_tool_uses_20250919`**

`clear_tool_uses_20250919` is the server-side context editing option on the Claude API for clearing old tool results later in a conversation. It is in beta, under `context-management-2025-06-27`. For applications that rely on preserved thinking, where replayed `thinking` blocks are checked against the conversation that preceded them, it replaces trimming `tool_result` content in client code. Client trimming changes history that was already sent and is diagnosed as `tool_results_rewritten`, while clearing through context editing leaves the earlier thinking usable.